# Four Payload and Ordering Slips with Custom Tools in Claude Managed Agents (Python)

Custom tools are executed by the client, which answers each `agent.custom_tool_use` event through `client.beta.sessions.events.send` in the Anthropic Python SDK's beta namespace. These slips are easy to make.

**Slip 1: using one ID key for both replies.** The two client events name their ID field differently. A `user.tool_confirmation` has `type`, `tool_use_id` and `result`, where `result` is `"allow"` or `"deny"`. A `user.custom_tool_result` has `type`, `custom_tool_use_id` and `content`. The value is shared: both fields take the `id` of the `agent.custom_tool_use` event, such as `sevt_abc123`.

**Slip 2: passing the output as a bare string.** `content` is a list of content blocks, and the event itself sits inside the `events` list:

```python
client.beta.sessions.events.send(
    session_id=session.id,
    events=[
        {
            "type": "user.custom_tool_result",
            "custom_tool_use_id": "sevt_abc123",
            "content": [{"type": "text", "text": "All 42 tests passed."}],
        }
    ],
)
```

**Slip 3: treating approval as the whole answer.** When the call's `evaluated_permission` is `"ask"` and the user says yes, confirming is step one:

```python
{"type": "user.tool_confirmation", "tool_use_id": "sevt_abc123", "result": "allow"}
```

Running the tool is still the client's job after that, and its output follows as a `user.custom_tool_result`. The sequence is confirmation, then execution, then result.

**Slip 4: starting the turn before listening.** A streaming client enters `client.beta.sessions.events.stream(session.id)` first. The `user.message` that begins the turn is sent afterward, inside the open stream's `with` block.